Claude Fable 5.1 (`claude-fable-5-1`) is the first model that checks thinking sent back to it against the conversation, the test known as the prefix check. That makes it suitable for testing whether thinking in kept turns survives compaction, a Claude API beta. Whichever checking model is chosen, it has to handle every step: the conversation, the compaction request and the follow-up request. The reason is that a model that can't read a thinking block drops it and raises no error.